**Lab exercise: put the uninstall commands in order**

*Task.* You are removing self-hosted Claude Managed Agents from a GKE practice cluster. Needed files and keys are already saved. The dispatcher is the component that gives each session its own sandbox pod. Arrange these actions: (a) uninstall the Helm charts and delete the namespaces, (b) delete the sandboxes, (c) stop the dispatcher, (d) wait for cleanup.

*Answer.* The order is c, b, d, a. If Argo CD or a similar tool manages the deployment, switch off its automated sync permanently before any of them.

Start with c and b:

```bash
kubectl -n cma scale deployment/cma-dispatcher --replicas=0
kubectl -n cma delete sandboxwarmpools --all
kubectl -n cma delete sandboxclaims --all
kubectl -n cma delete sandboxes --all
```

The fourth line is an extra command for GKE. The charts can't go first, because `helm uninstall` leaves running the sandboxes that the dispatcher made for sessions, and they lose network access.

For d, rerun this until no sandboxes, sandbox pods or volumes remain:

```bash
kubectl -n cma get sandboxes,pods,pvc
```

Finish with a:

```bash
helm uninstall cma --namespace cma
helm uninstall cma-server --namespace cma-server
kubectl delete namespace cma cma-server
```

*Follow-up 1.* During d, the output still lists pods named `cma-egress`. Should you keep waiting? No. Those pods stay until the charts and namespaces are removed in a.

*Follow-up 2.* After a, disks that backed the deleted volumes still exist. Why? The storage class has the reclaim policy `Retain`, under which those disks remain until you delete them yourself.